**Process and container in Claude Agent SDK hosting**

Two terms matter when hosting a Python Claude Agent SDK agent. A *process* is one running Python interpreter with the SDK loaded, and it is what talks to the Anthropic API. A *container* is a packaged process plus its filesystem. That filesystem holds your agent code, the SDK, Node, and a place for sessions (the conversations the SDK writes to disk) to live.